**A blocked folder on another machine isn't blocked**

Anil, a video-pipeline developer, keeps finished renders on a studio file server. He listed that location among the places Claude Code's sandbox should deny, and he assumed the renders were now out of reach. Then Claude Code warned him: `sandbox deny path on another computer is not enforced`.

A sandbox deny path is a path that the sandbox is configured to block. Claude Code does not enforce such paths when they are on another computer, so Anil's entry isn't protecting the renders. The warning also appears as `Sandbox deny paths on another computer are not enforced`.

To find the affected entries, Anil runs this command from his project folder:

```
claude doctor
```

It lists the deny paths that are on another computer and shows how to block them.